**When a hook is stopped but its guarded action goes ahead**

In Claude Desktop on 3P (third-party), the action that a hook guards may run even though the hook was stopped. A blocked MCP tool is one possible cause. SSH sessions are stricter: there, everything short of an `allow` written against the tool's exact name can stop the hook. Administrators who rely on hooks may therefore need to mark the tool "Always allow" in the `toolPolicy` of its `managedMcpServers` entry.